**Q: Claude is rejecting the link my MCP server asks users to open. What are the URL rules?**

For a link elicitation, the Model Context Protocol (MCP) request that asks the person to open a URL in their browser, build the address for Claude on specification version 2026-07-28 like this:

- Use `https`.
- Include no user name or password.
- Use an ASCII host name with no label that starts with `xn--`.
- Don't point to an Anthropic site. In a chat conversation, Claude refuses links to claude.ai, claude.com, and some other Anthropic sites.

In a chat conversation, Claude shows the URL before the person opens it. When Claude refuses a link there, the person can decline the request but can't continue with it.